A Business Associate Agreement (BAA) with Anthropic does not, on its own, block an organization on Claude Platform on AWS from using Enterprise Frontier Safeguards (EFS), a beta feature. The agreement and the HIPAA readiness setting are separate matters. Where HIPAA readiness is turned on, the organization is unable to get EFS. An administrator checking eligibility on this platform should therefore look at whether HIPAA readiness is on for the specific organization, since a signed BAA alone does not settle the question.